A developer opens Monday's board and finds a dozen related tickets, all assigned to her. Working through them one after another looks slow, and she wonders whether anyone has managed such a pile all at once.

One engineer at Commure did. Tanay Tandon, Commure's CEO and founder, said in Anthropic's "The Claude Code guide for startups" (August 20, 2026) that the engineer "ran a ~13-ticket initiative with Claude subagents in parallel, each owning a ticket and its PR." The division was simple: each subagent took one ticket and the pull request (PR), the proposed code change, that went with it, and the subagents ran at the same time.

Tandon presented this as part of a wider pattern at Commure. Engineers there, he said, are orchestrating agent fleets, shipping fixes to production data problems the same day they're found, and running multiple PRs in flight simultaneously.